**`makeColors` input: `label`, `light`, `dark`**

`makeColors`, the theme builder used in Claude Code colors mods for the Desktop app's Code tab (Claude Code v2.1.324 or later), takes a `label` plus `light` and `dark` objects. Each holds `gray.anchors`, where `surface-0` is the background, `text-primary` is the main text, and `text-muted` is the faint text. Values are six-digit hex colors.

```javascript
const { theme } = makeColors({
  label: 'Paper',
  light: {
    gray: { anchors: { 'surface-0': '#efe6d3', 'text-primary': '#2a241d', 'text-muted': '#6a5f50' } },
  },
  dark: {
    gray: { anchors: { 'surface-0': '#1f1a15', 'text-primary': '#f0e7d7', 'text-muted': '#aca08d' } },
  },
})
```